**Today's per-person totals fall short**

A retailer's operations team shows Claude Enterprise spending on a wall display, with a breakdown by product beside a breakdown by employee. Each afternoon the product view contains an unlabeled amount, and the employee totals add up to less than the product view does.

This follows from how the Claude Enterprise Analytics API reports fresh data. In a cost or usage report grouped by `product`, rows not attributed to a known product have `product: null`, and some usage and cost from the most recent hours can sit there. That recent portion has no user either, so `user_usage_report` and `user_cost_report` leave it out. A later data refresh assigns the product, and the user if there is one.

The display should show `product: null` rows as unattributed and expect a gap for recent hours. Fetching those days again later picks up the assignments.